The Content Depth and Writing Quality standards for Task 1 (Company Research) in Anthropic's initiating-coverage skill, from the financial-services repository, govern the finished document. Each section must meet its minimum word count. Analysis should be substantive rather than just descriptive, use specific examples and quantitative data, cite sources throughout, and maintain objectivity and balance. The writing is to keep a professional, analytical tone, lead with key insights, and avoid generic statements.